An annual bias audit for AEDT used in hiring or promotion decisions is required in New York City, according to Anthropic's AI Governance Currency Watch (`references/currency-watch.md` in the `ai-governance-legal` plugin of anthropics/claude-for-legal). As of May 2026 the watch list recorded the requirement as in force and told readers to check it with the NYC DCWP. The rule behind the audit is Local Law 144.